# FAQ: steering a Claude Code session from first question to close

**How does Claude ask me for a decision when my request is ambiguous?**
Claude Code includes the `AskUserQuestion` tool, which poses multiple-choice questions to gather requirements or clear up ambiguity.

**Will a question expire if I step away?**
By default it won't. Questions from `AskUserQuestion` stay open until you answer them.

**Can Claude think through a design before it writes code?**
Yes. The `EnterPlanMode` tool has Claude design an approach first, in plan mode or in a sidebar.

**How does planning finish?**
`ExitPlanMode` does two things: it shows you the plan for approval, and it exits plan mode.

**Can I have a prompt run later in this same session?**
`CronCreate` schedules a prompt inside the current session, and the prompt can run once or recur. These tasks are called session-scoped scheduled tasks.

**I scheduled something by mistake. How is it undone?**
`CronDelete` cancels a session-scoped scheduled task by its ID. To review what has been scheduled, `CronList` lists all session-scoped scheduled tasks.

**Can Claude end the session itself?**
The `EndConversation` tool ends the session in two situations. One is the rare case of sustained abusive input. The other is your own request: you ask Claude to end the session, and then you confirm.